**Q: Am I right that the Probe SDK readiness gate isn't just a yes/no, and there's a middle result too?**

You're right. In the Zoom plugin's "Probe SDK Preflight Readiness Gate" use case, the readiness policy has three outcomes: `allow`, `warn` and `block`. The readiness policy is the decision step of the preflight check that uses Zoom's Probe SDK. It is applied after the diagnostics on the selected microphone, camera and speaker have run and after the network probe has produced its final report. At that same step the app presents next steps. The gate then controls the launch, since the meeting or session starts only when the policy permits it.